The order assistant at a print shop has the login for its file-transfer server sitting in the prompt, left over from a prototype. A teammate suggests cleaning it up for new chats only, so that long design threads keep Claude's earlier reasoning.

The usual preserved-thinking practice on the Claude API is to leave a running conversation's `system` and `tools` as last sent, so that its `thinking` blocks pass the prefix check for unchanged history. A secret, injected text or personal data that must be deleted overrides that practice. Remove the login from `system` and `tools` in running conversations as well as new ones, then delete all of their `thinking` and `redacted_thinking` blocks, accepting the lost reasoning. Each block can repeat the text and cannot be read or edited. Setting `prefix_mismatch_behavior` to `"drop_block"` is not enough, since the blocks would remain in stored history.